An unsupported plan or region can stop a Claude profile from going public without costing the person their username. In that case the message shown is "Your profile is private. Making it public isn't available for your account." A rejected picture is a separate problem, solved by picking another photo and retrying; its message reads "Your photo can't be used on a public profile." Claude profiles are an Ultra plan beta, and only Pro, Max, or Ultra plans can make one public.